A garden-planner app's bucket check reports that the Google Cloud Storage bucket comes from an earlier setup template. The developer considers editing roles by hand to catch up.

Hand edits to what the file created can lose data or end Anthropic's access. Customer-owned storage, in Enterprise Frontier Safeguards (beta), has an update path for this message, whether it came from **Test setup** or the Admin API's activate request:

1. Add any new Anthropic accounts wherever the existing ones were listed.
2. In the Claude Console, click **Finish setup**, enter the project's ID, and download the file over the old one in the folder.
3. Run `terraform init`, then the apply command with unchanged values. If the plan fails, or would destroy or replace anything, answer `no` and contact the Anthropic account team.
4. Wait 10 minutes, then click **Test setup** or activate the bucket again.